`message._request_id` exposes the ID of the API request that produced a message in the Anthropic Python SDK. The SDK fills the property from the `request-id` response header. Most methods return an object that has it, `client.messages.create()` among them. A value looks like `req_018EeWyXxfu5pfWkrYcMdjWG`, and it belongs in any report about that request sent to Anthropic.

```python
from anthropic import Anthropic

client = Anthropic()

message = client.messages.create(
    max_tokens=1024,
    messages=[{"role": "user", "content": "Hello, Claude"}],
    model="claude-opus-5-6",
)
print(message._request_id)  # for example, req_018EeWyXxfu5pfWkrYcMdjWG
```